Sharing a folder, unsharing it, or moving an Artifact or folder can change an Artifact's audience while its `updated_at` timestamp stays the same, so a time-filtered query to the Claude Compliance API does not pick up the change. Calling `GET /v1/compliance/apps/code/artifacts` without a time filter shows the current audience. That audience is the owner alone (`owner`), a named set of users (`users`), all members of the Artifact's organization (`org`) or anyone on the internet (`public`), and it is reported in `read_mode`.